**My site feels sluggish and I suspect it's awkward on phones too. If I run `/seo-audit` from Anthropic's marketing plugin, will it just say "slow", or will it point at reasons?**

It is meant to point at reasons. The page speed check in the marketing plugin's `/seo-audit` skill has Claude identify slow-loading pages together with their likely causes, and the skill names three: large images, render-blocking scripts and excessive redirects. Your phone concern falls under a separate check, mobile-friendliness. There the skill looks at four things: responsive design, tap targets, font sizes and viewport configuration. Both checks belong to the skill's technical SEO checklist, which covers foundations affecting crawlability and rankings.